**Q: Where does Anthropic keep its official plugins for Claude Code, and what do I type to install one?**

Anthropic's official plugin marketplace for Claude Code is called `claude-plugins-official`. It is a catalog of plugins kept in the `anthropics/claude-plugins-official` GitHub repository. To install from it inside a Claude Code session, give the plugin's name, then `@`, then the marketplace's name:

```
/plugin install commit-commands@claude-plugins-official
```

In that command, `commit-commands` is the plugin and `claude-plugins-official` is the marketplace it comes from. What follows the `@` is the marketplace name alone, without the `anthropics/` owner prefix that appears in the GitHub repository path.